To keep her database tidy, the developer of a home renovation estimator flattens nested objects before saving each message. One block, listing the tools Claude found, is nested two levels deep, and she is tempted to reduce it to a list of names.

That block holds the results of the Claude API's tool search tool, and it has to stay in the message history exactly as received:

```json
{
  "type": "tool_search_tool_result",
  "tool_use_id": "srvtoolu_01ABC123",
  "content": {
    "type": "tool_search_tool_search_result",
    "tool_references": [{ "type": "tool_reference", "tool_name": "get_weather" }]
  }
}
```

The `tool_use_id` matches Claude's search call. Inside `content`, the `tool_references` array points to the discovered tools, and the API expands those references throughout the history, which lets Claude reuse the tools in later turns without searching again. She stores the block unmodified and sends it back on the next request. Tool search supports Claude 4.5 and later models, including `claude-opus-5-6`.